An envelope arrives at a small app studio demanding that it stop using its product name, and the founder's lawyer wants the key details pulled out before anyone reacts. Receive mode of the cease-desist skill, in Anthropic's ip-legal plugin (claude-for-legal repository), starts there:

```
/ip-legal:cease-desist --receive ~/Downloads/incoming-cd-acme.pdf
```

In step 1 Claude is told to read the cease-and-desist letter and extract the sender (entity, signer, any outside counsel), the recipient, the delivery method and date, the asserted right, the alleged conduct, the legal basis, the demand and whether a deadline is stated, the threats, and the tone. Tone is classed as firm, soft or scorched-earth. The skill notes that a counsel signature usually signals seriousness.